The backup file is on disk, and the developer of a hiking trail guide is about to archive the session that produced the route maps. She hasn't looked inside the file and plans to extract it straight into her project directory.

Archiving a session on a self-hosted Claude Managed Agents server can't be undone, and the session can lose `/workspace` at the stack's next check, which can come at once. The `tar` copy of `/workspace` therefore needs verifying before she archives. First, she checks that the copy command printed no error. Second, she lists the archive's contents and confirms that the files she expects are there:

```bash
tar -tf route-maps.tar
```

Here `route-maps.tar` is her own name for the copy. When she extracts it, she uses an empty folder and leaves the project directory out of it.